Two features are on the roadmap at a language-learning startup, both using long-running agents on Claude Fable 5. One agent retags the audio library and reports now and then on how it is going. The other drafts practice dialogues that a teacher reviews word for word while the run continues. The team asks which one needs a special channel to the user.

That channel is a `send_to_user` tool, a client-side tool whose input the app displays verbatim without the agent ending its turn. It belongs wherever the user experience depends on delivering content, or direct user interactions, exactly as written mid-task. The dialogue agent qualifies, and its system prompt should also tell Claude Fable 5 to call the tool. The retagging agent only narrates routine progress, and for that the model's own summaries are typically adequate.